In-depth moderation of Model Context Protocol servers is largely left to upstream package registries (NPM, PyPI, and Docker are examples) and to downstream subregistries (the GitHub MCP Registry is one). The project that depends on them for this work is the official MCP Registry at `registry.modelcontextprotocol.io`, now in preview. It leans on those upstream and downstream registries because it is community supported and has limited active moderation capabilities.